`list_agents` and `send_to_agent`, the coordinator's tools for seeing and messaging roster agents in Claude Managed Agents (beta), do not reach the advisor. The advisor, a model configured for mid-turn strategic guidance, is not a roster agent: `list_agents` does not show it and `send_to_agent` cannot address it. Roster agents are also unable to consult it. Consultation is reserved for the session's primary thread.